**Claude Tag Admin**, the Enterprise-plan custom-role permission for administering Claude in Slack, covers neither session retention nor installation of the Claude GitHub App. Changing the **Retention period for Claude Tag sessions** setting requires the Owner role or a custom role that sets **Privacy** to **Can manage**. Installing the Claude GitHub App requires an owner of your GitHub organization.